Claude has just marked up a software vendor's agreement for Luis, a head of sales, and now he has to write to the vendor. He worries that a pile of edits will read as hostile, and he is unsure which points to lead with.

In the same conversation, Luis can ask Claude to turn the redlines, the edits marked on the contract, into a negotiation strategy. A follow-up prompt for this reads:

```text
Based on the edits, create a negotiation email that's collaborative but clear about our requirements. Prioritize the edits by what matters most, explain why we need each change, and suggest compromise language where we have flexibility.
```

That request sets a tone that is cooperative but firm about requirements. It also asks Claude to rank the edits, give a reason for each one, and offer compromise wording on the points where Luis has room to move.